Patches from the coding helper on an open-source stargazing app keep arriving without tests. The maintainer wants to add a standing rule to the helper's instructions and record which revision first contained it.

The helper is an agent in Claude Managed Agents, and its standing instructions are its system prompt. The Anthropic Go SDK changes that prompt with `client.Beta.Agents.Update`, in the `Beta` namespace. The call passes the stored agent ID, the agent's existing version and the new text:

```go
updatedAgent, err := client.Beta.Agents.Update(ctx, agent.ID, anthropic.BetaAgentUpdateParams{
    Version: anthropic.Int(agent.Version),
    System:  anthropic.String("You are a helpful coding agent. Always write tests."),
})
if err != nil {
    panic(err)
}
fmt.Printf("New version: %d\n", updatedAgent.Version)
```

An agent is immutable per version, so an update that changes it yields a new version. `updatedAgent.Version` is the number for the maintainer to note in the project changelog.